# Four mistaken assumptions about charging a linked customer

These corrections concern Linked billing, a beta on the Claude API through which your product's requests can be charged to a customer's Claude organization after the customer approves your OAuth app.

**"Once linked, the customer pays for everything."** The payer is decided on each request, and it can be you or the customer. An organization that Anthropic has limited to billing customers has no such choice and must bill the customer.

**"The profile header is enough."** Charging the customer takes three pieces. The `anthropic-user-profile-id` header names the user profile that holds their connection. The body carries `billing_policy` with `bill_to` set to `"user_profile"`. The request also sends the `user-profiles-billing-2026-10-01` beta header. With the Python SDK and `claude-opus-5-6`:

```python
client = anthropic.Anthropic()

message = client.beta.messages.create(
    model="claude-opus-5-6",
    max_tokens=1024,
    messages=[{"role": "user", "content": "Summarize this ticket."}],
    betas=["user-profiles-billing-2026-10-01"],
    user_profile_id="uprof_01HV9Z",
    billing_policy={"type": "billing_policy", "bill_to": "user_profile"},
)

for block in message.content:
    if block.type == "text":
        print(block.text)
```

**"A mixed-up profile ID will raise an error, and tests cost nothing."** Both halves are wrong. If the ID belongs to a different linked customer, Anthropic bills that organization and no error tells you, so check the ID on every request. A test customer, meaning a second organization of your own, is charged real money for calls like the one above.

**"A spend-limit refusal always means the customer's cap on my app."** The cap is one of three causes of `linked_organization_spend_limit_reached`. The code also appears when the customer's organization reaches its own monthly spend limit, or when no credit on their account can pay. A separate code, `user_profile_not_billable`, can mean that the organization can't be billed, for example because billing was never set up.